The auto-compact window in Claude Code defines how full the context window is allowed to become before Claude Code compacts the conversation. It can be set with the `/autocompact` command, the `autoCompactWindow` setting, the `--autocompact` flag or the `CLAUDE_CODE_AUTO_COMPACT_WINDOW` environment variable. None of these methods can push it past the model's own context window, because Claude Code caps the value at that size.